**Changed a group's plugin access, but `updated_at` on the plugin didn't move**

*Did my write fail? A second call with another group ID gave me a 404, so I'm suspicious of both. This is Claude Enterprise.*

An unchanged timestamp is expected. Setting an installation setting through the Plugins API (`POST /v1/organizations/plugins/{plugin_id}/installation_settings/{target}`, scope `write:plugins`) does not alter the plugin's `updated_at`. The change is recorded on the Activity Feed, and a successful call returns the setting.

For the `404`, check the group first. A group target must be one that your organization can see in `GET /v1/organizations/rbac_groups`, so look for the `rbac_group_` ID in that list. The endpoint also returns `404` for member-owned plugins, because installation settings apply only to organization-owned ones.